Two engineering managers compare notes over lunch. Tomás runs a game studio on a Claude Team plan and wants automated comments on his GitHub pull requests. Hana works at a larger firm on a Claude Enterprise plan whose organization has zero data retention enabled, and she wants the same thing.

The feature they have in mind is Code Review for Claude Code, which analyzes GitHub pull requests and posts findings as inline comments. It is available on Team and Enterprise plans, so Tomás's studio can use it: an Owner or Primary Owner enables it once for the organization. Hana's case is the exception. Code Review isn't available for organizations with zero data retention enabled, so being on an Enterprise plan is not enough for her organization to use it.